**Which token authenticates a telemetry update on Google Cloud**

A request to `claude.googleapis.com` that updates a telemetry destination on Google Cloud (Anthropic managed) authenticates with a Google access token rather than an Anthropic API key. The token goes in an `Authorization: Bearer` header and comes from Application Default Credentials. In the curl example, shell command substitution fetches it at call time from the `gcloud` CLI:

```bash
-H "Authorization: Bearer $(gcloud auth application-default print-access-token)"
```